A backend engineer at a pet-supplies store needs to know which piece of the sample code connects the assistant to store data, so that she can try it locally and later substitute her own. In the `merchant-agent/managed-agents` directory of the anthropics/commerce-agents repository, that piece is `merchant-mcp-server/`. It is the reference MCP server, built over a `MerchantBackend`, and it is the part a deployment replaces. She starts it like this:

```bash
python merchant-agent/managed-agents/merchant-mcp-server/merchant_mcp_server.py
```

The server listens at `127.0.0.1:8201/mcp`. The merchant agent on Managed Agents is hosted by Anthropic and calls the server over HTTPS, so that local address has to be reached through an HTTPS tunnel or her own gateway. The server's README covers this step.